A data analyst's agent asks a Model Context Protocol (MCP) server to generate a large quarterly report, a job that runs for a long time. The developer supporting her considers defining a "report finished" event and subscribing to it so the agent hears when its own job is done.

MCP Tasks is the right choice here, not MCP Events. When a client is waiting for the result of a long-running operation that it started itself, it should use Tasks. MCP Events, the official extension in Beta identified as `io.modelcontextprotocol/events`, is meant for things that happen in upstream systems when nobody is asking, such as a new email, a repository push or a production incident. The deciding question is who started the work. The analyst's agent requested the report, so the developer uses Tasks for it and keeps Events for outside activity that the agent didn't trigger.